Watching a BlueField and its attached host for suspicious activity is the job of a packaged runtime-security container that sits on the BlueField side. This container is the DOCA Argus Service. Users who need to deploy it or operate it are the audience for one skill in the Claude marketplace's NVIDIA DOCA plugin, the skill named doca-argus.